**Q: Does the closing event of a raw Claude API stream include the finished message? I'd like to ignore everything else and read it from there.**

That won't work, because the closing event has no message in it. In the Claude API's raw Server-Sent Events stream, the last event is `message_stop`, and its payload holds only its type. The message object travels in the first event, `message_start`:

```
event: message_start
data: {"type":"message_start","message":{"id":"msg_...","type":"message",...}}

event: message_stop
data: {"type":"message_stop"}
```

Read metadata such as the message `id` from `message_start` and treat `message_stop` as the signal that the message is complete. The text arrives between the two in `content_block_delta` events. If you want a complete message object handed to you, the TypeScript SDK provides `stream.finalMessage()`.